Claude Fable 5.2 comparisons on Anthropic's SWE-bench Pro subset cover 463 problems. Its grading containers had no network access, and the reference solution fails without network access on 15 of the 478 problems used for Claude Opus 5.5. The Claude Fable 5.1 and Claude Opus 5.5 figures shown alongside were graded with network access, so the problem set matches but the grading setup does not. Fable 5.2's costs are estimates, since metering was applied to each attempt's token totals rather than to each request.